**A card that isn't listed may still be stored**

Not seeing an old card under Settings > Billing does not prove it is gone. For Claude Pro, Max, and Ultra subscriptions bought on the web, some previously used cards are absent from the list yet can stay on file with Anthropic's payment processor. Getting such a card deleted requires contacting the support team, and the same route applies to anyone who needs to remove their sole card.